A script that has only a file path to a PDF can still request cited answers from the Claude API in a single message. Three Python calls produce the payload: `read_bytes()` loads the file, `base64.standard_b64encode` encodes it, and `.decode()` yields the string for `data`.

```python
pdf_base64 = base64.standard_b64encode(
    pathlib.Path("/path/to/document.pdf").read_bytes()
).decode()

content = [
    {
        "type": "document",
        "source": {
            "type": "base64",
            "media_type": "application/pdf",
            "data": pdf_base64,
        },
        "citations": {"enabled": True},
    },
    {"type": "text", "text": "Summarize this document."},
]
```

Citations need extractable text in the PDF. This inline method is the `base64` source.